Anthropic's rule of thumb for overlap between skills and the Model Context Protocol (MCP), given in its December 19, 2025 article, splits instructions in two. MCP instructions cover how to use the server and its tools correctly. Skill instructions cover how to use them for a given process or in a multiserver workflow. As an example, a Salesforce MCP server might specify query syntax and API formats, while a skill would specify which records to check first, how to cross-reference them against Slack conversations for recent context, and how to structure the output for a team's pipeline review.